**Pacific Community Ventures: Two Problems of Scale in Community Lending**

Pacific Community Ventures (PCV) is a small nonprofit lender in North America and the subject of a Claude customer case study. Its mission is to create good jobs in the communities it serves, and it pursues that goal by backing small business owners who can't get capital or quality mentorship from traditional banks. The work has two halves: research that centers workers and owners, and lending to entrepreneurs whom conventional finance overlooks. According to the case study, both halves share a weakness, which is that tools built for scale tend to lose the individual person.

In research, the weakness took the form of a tradeoff. A multiple-choice survey could reach hundreds of clients at once, but it reduced their answers to checkboxes. One-on-one conversations captured real depth and reached only a handful of people. Chief Data Officer Sachi Shenoy said of standard surveys, “You don’t lift people’s voices and their stories in that format.”

In lending, the issue was who gets a fair hearing. PCV's applicants often arrive with sparse financials, no credit score and no banking history, which is the profile a conventional risk model is built to screen out. Underwriters, the staff who decide on applications, have always made such calls through hours of conversation. PCV wanted to know whether AI could make that faster without importing the biases that community lenders exist to correct.

PCV's own team built one Claude-powered solution for each half. AIKKA, a voice survey tool, serves the research. An underwriting co-pilot, still in early development when the case study was written, is meant for the lending.